**Design note: a fact-check endpoint built on Claude's web search tool**

**Purpose.** The endpoint takes a draft and verifies every numeric and regulatory claim in it against the live web.

**Choice of tool.** We use web search, a server tool on Claude Platform. With a server tool, our part is an entry in the `tools` array of `messages.create`, and Anthropic performs the execution on its infrastructure. We therefore operate no search crawler and write no tool implementation, which makes this the shortest path to a feature that could otherwise take weeks.

**Core call.** The sketch uses the Anthropic Python SDK with `claude-opus-5`.

```python
import anthropic

client = anthropic.Anthropic()

def fact_check(draft):
    response = client.messages.create(
        model="claude-opus-5",
        max_tokens=1024,
        tools=[{"type": "web_search_20260209", "name": "web_search"}],
        messages=[
            {"role": "user", "content": f"Verify every numeric and regulatory claim in this draft:\n\n{draft}"}
        ],
    )
    return [block.text for block in response.content if block.type == "text"]
```

**Control flow.** The function has no agent loop. It doesn't inspect `stop_reason` or return tool results to the model, because the search result is delivered within the same response. That response holds the tool call made by `claude-opus-5` and a text answer with search citations folded in. The function returns the text.

**Known limit.** A claim that is validated on the internet can still be false. The endpoint's output is not final, and Claude's work should always be double-checked before anyone relies on it.